Curative, a health insurer, was answering emailed or faxed claims disputes in under 30 minutes with human-agent teams, as of Anthropic's November 10, 2026 article. CEO Fred Turner said those responses used to take about 90 days. He contrasted Curative's approach with the industry's: "Most payers use a set of templates that are mail-merged together." Providers dealing with Curative, he said, now get a customized letter that explains the specifics of the individual claim, what's happening, and why.